Cursor reuse on retry is safe in Anthropic's Compliance API. A cursor or page token from a successfully returned page remains valid, and a request that fails with a 5xx status, a timeout, or a network error does not advance the paging position. The client retries the same request with the same cursor, and it adopts the next cursor only after storing the page that cursor points past. Page tokens on the local session endpoints are the exception over longer pauses.